Dana runs a two-person upholstery shop and has a meeting with her accountant next week. She wants her numbers in order beforehand, and she wonders whether an AI assistant will try to tell her what to file.

The tax-season-organizer skill, part of Anthropic's Small Business plugin in the anthropics/knowledge-work-plugins GitHub repository, is built for that handoff. A skill is a set of instructions that Claude follows, and this one prepares tax-season materials for the owner's accountant. Its framing note reads: "This skill produces prep material for a CPA, not tax advice." It tells Claude to say so early and to state every assumption explicitly, so that the accountant can adjust. Dana should therefore expect a structured document her CPA can work from directly, with the assumptions written out, and the tax judgment stays with the CPA.